A paralegal wants to load a proof table into the team's tracker but also needs the exact quotations close by so she can check each citation.

The `/claim-chart` skill, in the Litigation Counsel plugin of Anthropic's claude-for-legal repository, always calls for two CSV files for every chart, whether it is a patent claim chart or a civil element chart:

```
[chart-slug].csv
[chart-slug]_sources.csv
```

Here `[chart-slug]` stands for the chart's short name. The first file holds the values. The second is its companion and holds the verbatim quotes, the pin cites (references to an exact page, paragraph or line) and notes. She can import the values file into the tracker and open the `_sources` file when she compares a quotation against the deposition or exhibit it came from.